`auth.issuer`, in the response to creating a `wag` credential, holds your organization's issuer URL, for example `https://identity.anthropic.com/issuers/iss_abcdefghijklmnopqrstuv`. All your `wag` credentials share it, it identifies your organization in every grant, and it doesn't open in a browser. Register the full URL with the MCP server's authorization server and give your agents access there; the server's documentation or admin settings show where. This is part of workload authorization grants, a by-request Claude Managed Agents beta on the Claude API.